Sofia copied a plugin's guard script onto a remote server and saw a command get blocked in Claude Desktop. She can't tell whether her copy did it or the plugin's original, because both print the same text.

To test a plugin hook copied into Claude Code managed settings on an SSH remote machine, she adds a marker word, such as "pineapple", to the message that the copied script blocks with. She starts a new SSH session in Claude Desktop as a user that the hook applies to, and tries a harmless action that the hook should block. The test passes if the action is blocked and her word appears in the message. She then takes the word out of the script.

If the test fails, she rechecks the plugin variables she replaced, the programs that the scripts call, and the permissions on the scripts' folder.